**Archiving a Claude environment with a gcloud access token**

Given a Google Cloud project, a workspace ID and gcloud application-default credentials, this command archives an environment:

```bash
curl https://claude.googleapis.com/v1/projects/$ANTHROPIC_GOOGLE_CLOUD_PROJECT/locations/global/workspaces/$ANTHROPIC_GOOGLE_CLOUD_WORKSPACE_ID/invoke/v1/environments/$ENVIRONMENT_ID/archive \
    -X POST \
    -H 'Content-Length: 0' \
    -H 'anthropic-version: 2026-10-21' \
    -H 'anthropic-beta: managed-agents-2026-04-01' \
    -H "Authorization: Bearer $(gcloud auth application-default print-access-token)"
```

Three shell variables fill the URL: the project, the workspace and the environment ID. The token comes from running `gcloud auth application-default print-access-token` inline, and the POST has no body. It is the Google Cloud (Anthropic managed) version of the Claude API's beta Archive Environment call, which ends the environment's use for new sessions.